Tomasz, a front-end developer, asks Claude in the desktop app to chart how his team's build times changed over a month. A chart appears in the chat, which puzzles him: he had understood that Claude doesn't generate pictures, and he wonders whether an image generator drew it.

The explanation lies in how the visual is made. Claude generates its diagrams, charts, and interactive visuals using HTML and SVG, the web's markup language and its vector graphics format. It still doesn't generate photos or illustrations the way image-generation tools do.

Since the chart is built from HTML and SVG, Tomasz can interact with it and ask Claude to adjust it. This capability, custom visuals in chat, is in beta on Claude web and desktop.